**Q: New to this repo. There's a file named `add-imap-uid.sql` in the email-agent demo of claude-agent-sdk-demos. What did it change, and when?**

That file is a database migration dated 2025-10-28. It added a column named `imap_uid` to the `emails` table in the email-agent demo's SQLite database, `database/emails.db`. The column stores IMAP server UIDs, the identifiers the mail server has for messages.

The reason for keeping them is that the demo can perform IMAP operations such as star, archive and mark as read directly, without searching. You'll find the file in the `database/migrations` directory of the email-agent demo in anthropics/claude-agent-sdk-demos. After you apply it, rows that already existed hold `NULL` in `imap_uid`, and newly synced emails get their UIDs.